**Update Claude Code Managed Settings Configuration and `503`**

Update Claude Code Managed Settings Configuration (`POST /v1/organizations/claude_code/managed_settings/configuration`) writes an organization's Claude Code managed settings mode and RBAC Group order. When a write to it returns `503`, the change may have been applied anyway, so the status alone does not show that nothing happened. Retrying the write is safe. The endpoint is part of the Claude Code Managed Settings API, in beta for Claude Enterprise organizations only.